Claude is never called for a Messages API request that puts text or an image ahead of an async tool's late result (a follow-up `tool_result` for a call first answered with `status: "running"`). The API rejects the request first, with a 400 `invalid_request_error` whose message contains `` `tool_result` blocks must come before other content ``. That phrase is only part of the message. This 400 applies outside batches. Batch processing doesn't support async tools, so there a request with the wait tool or a `status` field on a `tool_result` block ends as `errored`.